**Middleware as a retry point, and the features it collides with**

The Claude SDKs let a developer wrap every request in custom code called SDK middleware. That code can act before the SDK sends a request and again after the response comes back. Client-side fallback, in beta on the Messages API, is built on this mechanism: after a refusal, it submits the original request to the next model on its list.

```python
from anthropic import Anthropic, BetaRefusalFallbackMiddleware

client = Anthropic(
    middleware=[BetaRefusalFallbackMiddleware([{"model": "claude-opus-4-8"}])],
)

response = client.beta.messages.create(
    model="claude-opus-5-5",
    max_tokens=1024,
    messages=[{"role": "user", "content": "How do I prevent buffer overflows in C?"}],
)
print("Served by", response.model)
```

In this Python example, one setting on the client covers each beta Messages call it makes. Three other features interact with that arrangement, and they do so in different ways.

Fast mode is a conditional problem. A request sent with `speed: "fast"` still has that setting when it's retried. If the fallback model lacks fast mode, the retry can fail unless the setting is removed.

Message threads are a firmer problem. When a request continues a thread, its retry fails. Developers can meet this without having chosen threads themselves, because the SDK tool runner uses them by default.

Resumable Messages is an outright exclusion in two setups. The middleware can't be combined with `resumption` turned on, and it can't be combined with the automatic resume that the SDK helpers provide. Code that relies on either one can't also use client-side fallback.